# iOS and Android Compared for the Zoom Meeting SDK for Web

According to the browser support reference in the Zoom plugin (a partner-built Claude plugin in the anthropics/knowledge-work-plugins repository), the two mobile platforms decide feature support for the Zoom Meeting SDK for Web in different ways.

| Question | iOS/iPadOS | Android |
|---|---|---|
| Browser engine | WebKit for every browser, Chrome and Firefox included | Chromium for most browsers |
| What determines features | The iOS version | The Android OS version and the Chrome version |
| 720p in landscape mode | iOS 16.4+ | Chrome 112+ |
| Firefox | Runs on WebKit like the other browsers | Not supported, because it uses the GeckoView engine |

On iOS and iPadOS the browser's own version number does not determine what works. Three operating system releases matter: iOS 15.2+ brings SharedArrayBuffer support, iOS 16.4+ brings WakeLock along with landscape 720p, and iOS 17+ has improved WebRTC performance.

Android has two numbers to check. Android 10+ has full support, and landscape 720p depends on Chrome 112 or later. Samsung Internet adds a complication, since it is built on Chromium but numbers its releases by a scheme of its own. Version 20.0 corresponds to Chromium 106, version 21.0 to Chromium 111, and version 22.0 to Chromium 118.

WebRTC video is marked as supported on both mobile platforms. The reference lists it for Chrome on Android and iOS, and for Safari and the WebKit-based browsers on iOS, with a caveat that hardware variations give some Android device models specific limitations. Beyond mobile, it is listed for Chrome on Windows, macOS and ChromeOS, Edge on Windows and Safari on macOS, while the Firefox column of the feature matrix shows it as unsupported.